**How to print Claude's reply as it is generated, using the Anthropic Python SDK**

Streaming lets a program show a Claude Messages API response while it is still being produced. The Anthropic Python SDK has more than one way to stream, and it supports both synchronous and asynchronous streams. This guide uses a synchronous one.

1. Create a client.
2. Call `client.messages.stream()` in a `with` statement, passing the model, the messages and `max_tokens`.
3. Loop over `stream.text_stream` and print each piece of text.

```python
import anthropic

client = anthropic.Anthropic()

with client.messages.stream(
    max_tokens=1024,
    messages=[{"role": "user", "content": "Hello"}],
    model="claude-opus-5-6",
) as stream:
    for text in stream.text_stream:
        print(text, end="", flush=True)
```

Passing `end=""` stops `print` from adding a newline after each fragment, and `flush=True` sends each fragment to the terminal immediately.

Underneath, the `.stream()` call keeps the HTTP connection alive with server-sent events (SSE). These are the same kind of events that a direct API caller receives by putting `"stream": true` in the request that creates a Message, and they carry text, tool use and thinking deltas.

Developers moving this pattern to another language need to check the method name. The TypeScript SDK, like the Python one, uses `.stream()` and offers multiple ways of streaming. Java calls it `.createStreaming()`, C# `.CreateStreaming()`, Go `.NewStreaming()` and Rust `.create_stream()`. The PHP SDK streams through `createStream()`, written as `->createStream()`.